**`compactBeforeNextTurn()` in the Anthropic TypeScript SDK tool runner**

`compactBeforeNextTurn()` belongs to the tool runner, one of the tools features of the Anthropic TypeScript SDK. It was added in version 0.127.0, released on 2026-09-18. A later tools feature came in version 0.129.0 (2026-09-28), which made it possible to start tool calls while the reply was still streaming. That early start was optional.